The DataHub Skills plugin in the Claude marketplace has three slash commands for connector development. `/connector-planning` plans a new DataHub connector: it researches the source system, maps entities, designs the architecture and creates a planning document. `/connector-review` reviews DataHub connector code for standards compliance and quality. `/load-standards` reads the golden connector standard files and confirms that all of them have been loaded.